**If a workload must run on HIPAA-eligible features, is there some configuration of Claude Managed Agents in which async tools would qualify?**

No. Async tools in Claude Managed Agents have the HIPAA status "Not eligible," so a workload that requires HIPAA eligibility can't rely on them. Async tools are the beta feature that lets the agent keep working and answering messages while its tool calls run.

The restriction isn't peculiar to this one feature. It applies to all Managed Agents sub-features, which means that combining async tools with other Managed Agents features, or replacing them with another one, leaves the status unchanged. Self-hosting doesn't supply a way around it either: the self-hosted exception concerns zero data retention (ZDR) under Legacy ZDR, and no HIPAA exception is listed.